# Questions and answers for new Claude apps gateway operators

**Is the configuration spread over several files?**
No. One YAML file, conventionally named `gateway.yaml`, configures a Claude apps gateway deployment. It states where the gateway listens, how developers sign in, where inference is sent, and which policies and telemetry are in force.

**How does the gateway find that file, and when does it load it?**
The path is passed on the command line with `claude gateway --config /path/to/gateway.yaml`. Loading happens once, at startup.

**Which sections deal with spending?**
Three optional ones do. `admin` holds Admin API auth and retention for spend limits. `enforcement` chooses fail-open or fail-closed behavior for spend limits. `pricing` carries contracted rates and a multiplier, which apply both to the spend meter and to the cost figures shown to developers.

**Can different teams get different settings?**
The optional `managed` section assigns managed settings policies by identity provider (IdP) group.

**Where does an admin curate the list of models?**
The `models` section and `auto_include_builtin_models` cover the admin-curated model list and the IDs for each upstream, meaning each destination that inference is sent to.

**How do I test capacity without sending traffic to a model provider?**
Use `load_test_mode`, which exists for load testing the gateway with no calls to a model provider.

**Can I display a message when developers sign in?**
Yes. `login_notice` defines a notice that developers see at sign-in.

**How does data reach my observability stack?**
The optional `telemetry` section configures OTLP forwarding to it.